**Annotated snippet: compacting exactly what was last sent (Python SDK, Claude Opus 5.6)**

Keep-tail compaction, a beta Messages API feature for select models, summarizes the older messages and keeps the newer ones verbatim behind the summary block. Here the cut is taken from a request that already went out.

```python
sent = list(history)  # snapshot of this request's messages
response = client.beta.messages.create(
    model="claude-opus-5-6",
    max_tokens=8192,
    system=SYSTEM,
    betas=["compact-2026-09-04"],
    messages=sent,
)
history.append({"role": "assistant", "content": response.content})

# ...more turns are appended to history...

tail = history[len(sent):]
summary = client.beta.messages.create(
    model="claude-opus-5-6",
    max_tokens=16000,
    system=SYSTEM,
    betas=["compact-2026-09-04"],
    messages=sent,
    compaction={"type": "summarize"},
)
```

*The snapshot.* `sent` holds the `messages` of one earlier request, and the compaction call receives that list with nothing added or removed. `tail` is whatever `history` gained afterward. Once `summary.stop_reason` is `"compaction"`, the returned block goes first and `tail` follows it unchanged, thinking blocks included.

*Why this cut.* If the application returns thinking blocks on a model with preserved thinking, the thinking inside `tail` is valid only while the conditions for kept thinking are met. One condition concerns cut position, and the end of an earlier request satisfies it. The other conditions still apply.

*The beta value.* The feature requires `compact-2026-09-04`, passed through `betas`.

*The model.* Claude Opus 5.6 is listed for the feature on all supporting platforms apart from plain Amazon Bedrock and Microsoft Foundry (hosted on Azure), and Opus 4.6 shares those two exceptions. Opus 4.7 is absent only from Azure-hosted Foundry. An application that must also run on those platforms can choose Opus 5.5, Opus 5 or Opus 4.8, each listed everywhere the feature is offered.